**Absolute pixel coordinates in a Claude prompt**

Absolute pixel coordinates are positions measured from the image's top-left corner, and your prompt should request them explicitly, for example: "Return the click point for the Submit button as `[x, y]` in pixel coordinates." If you resized the image to the model's limits before sending it to the Claude API, apply the returned values directly to that image. Normalized values are computed in your code. The divisor is the width and height of the image you sent, never the original's dimensions or the padded dimensions.